Two tools live on Tomás's MCP (Model Context Protocol) server, and both answer Claude Code with MCP tasks, handles that Claude Code polls for status. One transcodes video for about twenty minutes, and its logs fill with status requests. The other resizes a thumbnail in fifteen seconds, yet Claude seems slow to notice that it is done. Tomás had been sending one interval for both.

The `pollIntervalMs` field, the milliseconds between `tasks/get` status checks, should match the length of the job. For work that runs longer than a minute, such as the transcode, he sends a value from 10000 to 30000 so that his server answers fewer checks. For a shorter job, such as the thumbnail, he sends 2000 so that Claude gets the result sooner. The field goes in both the `tools/call` answer and the `tasks/get` responses.